A cost engineer needs to see how suppliers rank at each order size, and one bid leaves tooling out entirely. If that blank counted as zero, the bid would look cheapest. Step 12 of the supplier-quote-request skill in Claude for Manufacturing shows a missing value as *not stated*, never zero.

The comparison has one table per quantity break, meaning each quantity that suppliers were asked to price. Each table covers unit and extended price, tooling, MOQ (minimum order quantity), lead time, clauses, exceptions and validity, plus a Source column naming each bid's file so the engineer can trace a number back. The tables are computed by code over the bid records, and they come with a figures block, the skill's internal listing of computed figures.